**The fallback model was configured, yet the refusal came back**

If a Claude API request with server-side fallback returns the earlier refusal unanswered, check your fast mode limit on the fallback model. A limit of 0, or one that has been used up, produces exactly this result when the entry is restricted to fast speed. The same restriction turns the entire request into a 400 error if the named model has no fast mode at all. Both outcomes trace to `speed: "fast"` on the fallback entry, which rules out a standard-speed attempt.